A support lead at a software company notices that Claude Tag's reply mode in the sales team's Slack workspace is not what he expected. Before changing anything, he wants to know where that value was decided.

The `sources` object answers this. It appears in the response of Get Slack Workspace, the beta Claude API endpoint at `GET /v1/organizations/claude_tag/slack_workspaces/{id}`, and it names the settings level that each value comes from. He can look up `reply_mode` in `settings` for the value and `reply_mode` in `sources` for its origin.

The optional query parameter `include_inherited` changes what `settings` contains: either what the workspace itself stores, or what applies after the organization's Slack defaults. The `sources` object names the levels in both cases, whether or not that parameter is set.